An MCP server whose connection attempt throws shows up in three places from release 0.3.257 of the Claude Agent SDK for TypeScript: under `errors`, under `added`, and as a `failed` row in `mcp_status`. Earlier releases put such a server under `errors` alone. A host checking connection health should consult `errors` or the status row. The `added` and `errors` lists both belong to `mcp_set_servers`.